The `/semester-handoff` skill does not assign incoming students to cases. In the legal-clinic plugin of Anthropic's claude-for-legal repository, that decision belongs to the clinic's professor. The skill records what the assignment is without picking anyone, and where the incoming owner of a case is not yet known it marks the case "TBD — professor to assign".